**Code sessions in the Claude Desktop migration to Claude Enterprise**

Code sessions migrate according to whether Claude Code on the computer trusts their folder. When Claude Desktop moves from a cloud provider to Claude Enterprise, a Code session in a trusted folder comes over automatically. A Code session in an untrusted folder on that computer needs action from the user, who first trusts the folder and then adds the sessions in **Settings > Privacy > Import**. Until both are done, those sessions are not migrated.